Contact groups in the Zoom Users API live under `/contacts/groups`, apart from the `/groups` endpoints, and have their own tag, Contact Groups, with 8 operations. The partner-built Zoom plugin in Anthropic's knowledge-work-plugins repository lists three paths for them: one to list and create contact groups, one to get, update and delete a contact group, and one to list, add and remove its members.

```
GET, POST           /contacts/groups
GET, PATCH, DELETE  /contacts/groups/{groupId}
GET, POST, DELETE   /contacts/groups/{groupId}/members
```